Ingrid translates novels and subscribes to Claude Max through the website. Her publisher sent her Max access as a year-end present, and she is trying to work out whether it gives her more time, a bigger plan, or nothing she doesn't already have.

The result depends on the tier of the Claude gift subscription compared with her own. For a Max subscriber on the web, a gift at the same or a higher Max tier extends or upgrades the Max subscription accordingly. A lower-tier gift is treated differently: its value becomes account credit that is applied automatically to future invoices. Ingrid redeems by opening the gift email on the web, clicking "Redeem your gift," signing in to the account that holds her Max subscription, and confirming.